**Optional sections allowed in a Claude cookbook notebook. List?**

Seven, as given by the cookbook-audit skill in Anthropic's claude-cookbooks GitHub repository, which Claude follows when auditing a notebook:

1. How It Works
2. When to Use This
3. Limitations & Considerations
4. Troubleshooting
5. Variations
6. Performance Notes
7. Further Reading

These sit apart from the four numbered parts of a notebook's structure. Of those, the Introduction, Prerequisites & Setup and Main Content are required, and the Conclusion is recommended.